Dev pushed a refactor of a payment retry routine and expected a handful of line comments from Claude. He found none, only a short note on the pull request, and he is tempted to tell his release manager that the change has been certified safe.

His repository uses Code Review, the GitHub pull request reviewer for Claude Team and Enterprise plans. Dev can confirm what happened by looking at the check run named **Claude Code Review**. When its title reads **Code review found no issues**, Code Review posts a note on the pull request in place of findings, which is the note he saw.

He shouldn't report it as a guarantee. Code Review uses AI and may miss bugs, security vulnerabilities or other issues, so this result doesn't mean that the code is error-free or secure.